Adding a new tool to Anthropic's Computer Use Demo, in the `anthropics/claude-quickstarts` repository, involves five tasks. Its parameters and return types need documenting, and it needs comprehensive tests. It has to use whichever result type is appropriate among `ToolResult`, `CLIResult` and `ToolFailure`. Two methods, `__call__` and `to_params`, have to be implemented. First on the contributing guidelines' list, and mandatory for every tool in the project, is inheriting from `BaseAnthropicTool`.